An operations coordinator spends hours each week sorting files and tracking tasks by hand. She has heard about AI agents that write code but assumes they are meant for programmers only.

Anthropic's 2026 Agentic Coding Trends Report predicts that coding will democratize beyond engineering. It says the earliest wave of agentic coding focused on helping professional software engineers work faster in familiar environments. For 2026 it forecasts that new form factors and interfaces will open agentic coding to non-traditional developers in fields like cybersecurity, operations, design and data science. As a sign that the shift is already underway, the report points to Cowork, a tool designed for non-developers to automate file and task management, which is the kind of work that fills her week.